**Does Claude Opus 5.6 change anything about data retention, and does it matter where I call it from?**

Yes, it changes the default. Anthropic's changelog entry of Dec 21, 2026 announced that Claude Opus 5.6 requires data retention by default. The model's ID in Messages API calls is `claude-opus-5-6`.

Where you call it from doesn't remove the requirement. Anthropic states that the default applies whether you use Claude Opus 5.6 directly from Anthropic or through a cloud provider, so reaching the model through a cloud platform still puts you under the same retention default as calling Anthropic's own API.